`get_current_datetime` is an example tool function, meaning a Python function that Claude can call in an application built with the Claude API. It gives Claude the current date and time. The function first rejects an empty format string, then uses Python's datetime module to read the current time and format it according to `date_format`.

```python
def get_current_datetime(date_format="%Y-%m-%d %H:%M:%S"):
    if not date_format:
        raise ValueError("date_format cannot be empty")
    return datetime.now().strftime(date_format)
```